# The Life of a Session in Claude Code 2.1.323, Stage by Stage

Several changes in Claude Code 2.1.323 take effect at particular moments in a session. This timeline follows them in order.

**At the start.** The context window is the amount of conversation a model can hold. For a model ID that it doesn't recognize, Claude Code now assumes 1M, where it previously assumed 200K. Setting `CLAUDE_CODE_DISABLE_1M_CONTEXT=1` keeps the assumption at 200K.

**While the conversation grows.** The `/autocompact` command can make the session compact earlier. For another vendor's model with a smaller window, the changelog advises setting `CLAUDE_CODE_DISABLE_1M_CONTEXT=1` before the session fills.

**When the window is full.** A session on such a model can fail every turn until `/clear` is run.

**After `/clear` or `/resume`.** These commands matter for agent teams. Split-pane agent teammates now check that requests come from their team lead, and plan approvals have to be re-sent after either command.

**When the lead is gone.** A split-pane teammate that outlives its lead has its asks refused.

**At removal.** The `claude rm` command and the agents view now describe a session as removed from the list, not deleted. The help text for `claude rm` states that the conversation is kept and that `claude --resume` lists it:

```bash
claude --resume
```

The two uses of resume refer to different things. `/resume` is one of the commands after which teammates' plan approvals must be sent again, and `claude --resume` is the command that lists a conversation after `claude rm`.